**I'm new to all this, so tell me if I've misread it. Was the pitch for Lovable's Code with Claude session basically that making a nice prototype and running a production platform aren't the same problem?**

You read it correctly. The description of the session "How Lovable vibecodes production software at scale" opened with this claim: "Vibecoding a beautiful, working prototype is easier than ever." It then argued that running a platform non-developers use to ship production software is "a different engineering problem." The session took up that second problem, with Lovable's Cofounder and CTO, Fabian Hedin, walking through the systems the company built to run Claude reliably at consumer scale.